Can an agent running on Amazon Bedrock be shown an image? It can, with any Claude model, provided the image is given as a base64 source. Linking to a hosted picture or referring to a Files API `file_id` is outside what Bedrock accepts. This is how vision works for Claude Managed Agents on that platform, and the Messages API on Bedrock follows the same base64-only rule.